**Since `claude -p` never shows the workflow approval prompt, I assume dynamic workflows just launch unchecked there. Right?**

Only the first half is right. In `claude -p` and in the Agent SDK, Claude Code doesn't display the approval prompt for a dynamic workflow, which is a JavaScript script that orchestrates many subagents. The launch is still checked, though. It happens through a Workflow tool call, and that call goes through the same permission evaluation as the rest of the session. Your deny rules, your ask rules, and `dontAsk` mode all apply to it.

For the workflow to start in these runs, give it a route to approval. Adding `Workflow` to your allow rules is one such route, and running in auto mode, where a classifier reviews the call, is another.